Anthropic's Lazy AI case study reports that Lazy AI, a platform for building web apps from conversational prompts, reduced code generation requiring multiple rounds of fixes by 51% with Claude. The model that Lazy AI had integrated for coding tasks was Claude 3.5 Sonnet. The case study credits the reduction with streamlining development workflows and improving efficiency.